**I teach sixth-grade English and I'm new to Claude for Teachers. If I ask for a lesson on RI.6.6, will the standard in my plan be a paraphrase or the real wording?**

The `k12-lesson-plan-creation` skill, from Anthropic's k12-teacher-skills repository, tells Claude to use the real wording. With the Learning Commons Knowledge Graph connected, Claude is to look up the standard using `find_standard_statement` with the subject set to English Language Arts:

```
find_standard_statement(code="RI.6.6", academicSubject="English Language Arts")
```

ELA codes look like RL.4.3, RI.6.6, RF.1.2b, W.8.1 and L.5.4. After the standard is resolved, its statement text goes into Section 1 of the lesson plan verbatim, exactly as written.